A circuit breaker reset in Inference hooks (Claude Enterprise) restores enforcement after sustained AI security server failures, and it happens in one of two ways. Manually, you fix the server and turn **Enforce verdicts** back on. Automatically, Anthropic sends the server a background test request, and a valid verdict, whether allow or deny, resets the breaker. The automatic route holds only while settings are untouched: changing any Inference hooks setting after the trip, rotating the signing secret included, ends it and leaves the manual route.